Rafael is setting up Claude Code on Bedrock for a small data engineering team. His draft instructions tell each person to paste an AWS access key and secret key into their setup, and he dislikes having those keys exposed.

Claude Code can be used through Bedrock or Vertex without exposing a secret key or access key, and the setup guides for each platform show how. For Bedrock, Rafael has two routes. In the first, he configures the AWS CLI:

```
aws configure
```

He then adds the necessary configs and runs Claude Code with Bedrock. In the second, he uses Bedrock API keys, an AWS feature that provides API keys for Bedrock usage and doesn't require full AWS credentials.